# Code review: a paging loop for `GET /v1/compliance/apps/chats`

This bash script was meant to walk through every chat that the Claude Compliance API's List chats endpoint returns for an org-wide query, meaning one without `user_ids[]`.

```bash
args=(-d limit=100)
while true; do
  page=$(curl -s -G https://api.anthropic.com/v1/compliance/apps/chats \
    -H 'anthropic-version: 2026-10-21' \
    -H "Authorization: Bearer $ANTHROPIC_COMPLIANCE_API_KEY" "${args[@]}")
  echo "$page" | jq -c '.data[]'
  [ "$(echo "$page" | jq '.data | length')" -lt 100 ] && break
  cursor=$(echo "$page" | jq -r '.data[-1].id')
  args=(-d limit=100 --data-urlencode "after_id=$cursor")
done
```

**The exit test is wrong.** A page may contain fewer chats than `limit`, or none at all, while `has_more` is still true. Counting entries can therefore end the walk early. Besides the `data` array, the response carries `has_more`, `first_id` and `last_id`, and the boolean `has_more` is what reports whether further records may exist.

**The cursor comes from the wrong place.** `after_id` takes the response's `last_id`, not the `id` of the final chat. Both `last_id` and `first_id` are set whenever `has_more` is true, including on an empty page, where `data` has no final chat to read. Pass the cursor along unchanged: it is an opaque string whose format may change without notice, so it should not be parsed or interpreted.

The two corrected lines:

```bash
  [ "$(echo "$page" | jq '.has_more')" = "true" ] || break
  cursor=$(echo "$page" | jq -r '.last_id')
```

**A reverse mode would not work here.** Paging backwards means sending `first_id` as `before_id`, and only per-user queries with `user_ids[]` support it. Org-wide queries like this one do not accept `before_id`.

**Ordering needs no change.** Results already arrive chronologically by `order_by`, `created_at` by default, with id breaking ties.